**How do I change Claude's instructions halfway through a chat in C#?**

*My app has a long-running conversation, and at some point I need Claude to follow a new rule. Do I rewrite the system prompt on the next call?*

Leave the top-level `System` parameter as it was. The Claude C# SDK supports a mid-conversation system message, which is an instruction that sits inside the message list itself. Append a `SystemMessageParam` to `Messages` right after a user message:

```csharp
messages.Add(new UserMessageParam { Content = "Now review the calling code." });
messages.Add(new SystemMessageParam { Content = "From now on, include type annotations." });
```

Here `messages` is your `List<MessageParam>`. The next `client.Messages.Create` call sends that list along with the original `System` text, and the new instruction travels in `Messages`.